A museum's exhibitions planner has spent a month saving articles, PDFs, screenshots and notes about visitor trends into one folder. The director wants a short written summary tomorrow.

According to Anthropic's Claude Cowork product guide, Claude Cowork can read a connected folder of this kind and turn it into a brief. The planner connects the folder, asks Claude Cowork to read everything in it, lists the points to cover, asks for a citation on each claim, and names the output file. The guide's own example saves the result as `competitive-brief.md` in the same folder.

What comes back is a structured markdown brief in the specified folder, with inline citations that tie each point to a source file. The guide says Claude Cowork will usually ask a clarifying question or two before starting, about audience, length or which sources to prioritize.